**Skills in Claude Science: From One Lab to an Organization's Catalog**

In Anthropic's Claude Science adoption roadmap, a skill begins as something a scientist saves during the pilot phase. A bioinformatician may wrap the lab's internal normalization pipeline so that all later sessions inherit it, and a group lead may wrap the lab's LIMS API. When pilot champions start doing this, the roadmap reads it as a strong signal of success. What they save becomes the lab's catalog, which can be shared organization-wide.

The scale phase carries the skills and specialists that worked in the pilot to additional groups. Research IT replaces per-lab installs with a managed deployment pattern made of four parts: a standard host per group for the Claude Science daemon (its locally running process), a vetted network allowlist, a curated skill catalog seeded from the pilot, and a defined set of compute-dispatch targets.

Reuse pays off, the roadmap argues, because so much computational biology shares structure. A single-cell skill built in oncology already covers most of what immunology needs. Anthropic expects skills to cross therapeutic areas, new hires to begin day one with encoded pipelines, and "can someone help me run this" requests to the bioinformatics core to fall.

The roadmap wants governance settled before scale, not after. Two decisions concern skills directly: who owns each one, and how it is QC'd before leaving its author's group. Two more concern how provenance bundles are retained for analyses feeding regulatory or publication outputs, and how the allowlist is reviewed when a group requests a new external database.